Events that occur while Anthropic is locked out of your key never reach the endpoints that depend on it. They are dropped with no later resend. The endpoints remain enabled throughout, and deliveries pick up again when the key is usable. The remaining job is to catch up on missed events, for instance by listing your customer-owned storage buckets and checking `status.healthy`. This describes Claude API organization webhooks (beta) whose endpoints hold values encrypted with the default workspace's customer-managed encryption key.